Accounting, finance, HR, inventory and education are named as fields in which teams run a spreadsheet agent on Google Sheets through Claude. What links them is that the work lives in a spreadsheet, and the five are given as examples rather than as a complete list. This account of who uses the agent comes from the Claude marketplace listing for the Autosheet plugin.